**Making the Salesforce plugin available from the console**

To let Claude Desktop users install the Salesforce plugin, an admin working in the Enterprise Admin Console needs a marketplace entry whose **Ref** is `claude-prod-ga` and whose **Installation** field is left empty, stored with **Save changes**. The entry is created by clicking **Add** and selecting **Salesforce** from the **From partners** list. These controls are under **Plugin marketplaces** on the **Plugins** page, found below **Desktop 3P** in **Organization settings** on claude.ai.